**`daily-production-report` does not post the report**

The `daily-production-report` skill in Claude for Manufacturing covers requests to post, send or share the morning report, whether to a Teams channel, by mail or to Slack. It tells Claude to say that it does not post and to supply the text ready to paste. The skill's sample wording is: *"I don't post to Teams. Here's the report as text to paste into the Production channel."* No send tool is called even where one is available, no offer to post later is made, and the report is still produced in full.